**Mentioning a file or another session in Claude Code**

To have Claude message another of your live sessions on the same machine, you can pick that session from an autocomplete list in Claude Code v2.1.232 or later, provided the current session has cross-session messaging. Sessions join the suggestions once one or more letters follow the trigger character. That character is `@`, the same one that brings up autocomplete for file paths.